MCP expands to Model Context Protocol. The protocol is open, and its job is standardization: it defines a common way for applications to supply context to large language models (LLMs). A frequent comparison calls it a USB-C port for AI applications. The analogy fits because MCP offers one unified way to plug AI models into different data sources and different tools.